Webhook-based tracking of Zoom Video SDK minutes has to remember each attendee's join time until they leave. The Zoom plugin's billing guide in anthropics/knowledge-work-plugins keeps this state in memory, noting that production code should use a database. Participants are stored under their `participant_id` with a `joinTime` and an initially null `leaveTime`, inside a session looked up by id in the `activeSessions` Map.

```javascript
function handleParticipantJoined(payload) {
  const { object } = payload;
  const session = activeSessions.get(object.session_id);
  
  if (session) {
    session.participants.set(object.participant.participant_id, {
      name: object.participant.user_name,
      joinTime: new Date(object.participant.join_time),
      leaveTime: null
    });
  }
}
```